**Design note: who holds the history for a preserved-thinking Claude app**

We are building an assistant on `claude-haiku-5-5`, a model with preserved thinking, and must decide who manages conversation history. The deciding constraint is the Claude Platform prefix check, applied to requests that send thinking blocks back.

**Why the constraint exists.** The reasoning in a thinking block concerns precisely the content ahead of it, namely `system`, `tools`, and the earlier messages, together called its prefix. Our experience with prompt caching carries over in part, though the penalty is heavier here. A changed prefix does more than miss a cache, since it makes the thinking after the change invalid.

**Option A: delegate the history.** When Claude Managed Agents manages it, we have nothing to change for the check, and the same is true of Claude Code and claude.ai. With the Claude Agent SDK the exemption is conditional: the SDK must manage the history, and the system prompt we pass to it must not vary.

**Option B: manage it ourselves.** Our code would then commit to being append-only:

- Assistant turns are resent in the exact form the API returned, empty-text thinking blocks included.
- Each conversation gets one `system` and one `tools` value, built once and reused on every request.
- Updates become new messages at the end and are never withdrawn or shifted.

This option frees us from further changes only if nothing rewrites our requests on the way. Should we adopt the MCP connector under Option B, we also have to pin every server's tool list.